**In Claude Desktop on 3P, how does a short name like `opus` know which of my listed models to use? I have two candidates.**

Two attributes of the `inferenceModels` entries decide that. `anthropicFamilyTier` states which Claude tier a model stands in for, with the values `sonnet`, `opus`, `haiku`, `fable` and `mythos`. A tier alias such as `opus` then uses the tagged model. If several models share the alias, it resolves to the first one listed, unless you mark another with `isFamilyDefault`. With these placeholder deployment names, `opus` resolves to the second entry:

```json
[
  {"name": "team-a", "anthropicFamilyTier": "opus"},
  {"name": "team-b", "anthropicFamilyTier": "opus", "isFamilyDefault": true}
]
```